An operations manager has a Claude Code routine scheduled to refresh a status page each morning. The page is an artifact, a page Claude publishes, and she has edit access to it. Too often she arrived to find the run waiting for approval and the numbers stale.

Claude Code 2.1.275, released September 17, 2026, changed this. Routine runs, both scheduled ones and those started with Run now, save data to an artifact the user can edit and republish its page without asking.

Three cases still ask for permission: public artifacts, first publishes and deletes. So she should expect a prompt the first time a page is published, and if her status page is public, the morning run will keep asking before it updates it.